"The button under the pricing table, the one that's slightly off to the left" is how a front-end designer keeps trying to describe a layout problem to Claude. She has also been taking screenshots with a separate tool, drawing circles on them and dragging the files into her Code session.

The Browser pane in the Code part of Claude Desktop can do this directly. Claude Desktop v1.25927.0, released on 2026-08-04, added capture and annotation for the page that the Browser pane is showing. She opens the page in the pane, captures it, marks up what she sees, and attaches the image to chat. External sites were included, so she can annotate a public website whose layout she wants to point to as well as her own page.